**Sonnet executors and the advisor nudge**

Sonnet sits in the middle for the mid-conversation nudge, a user message that reminds an executor model to call its advisor through the beta advisor tool in Claude's Messages API. Anthropic's tests showed no measurable change in pass rates for Sonnet executors, even though 74 percent of attempts nudged at turn 2 called the advisor immediately. Nudging a Sonnet executor is permitted, but timing needs attention: measure when it normally makes its first advisor call, and if it reliably begins at turn N, schedule the reminder for a turn later than N.